# The `git status` check in `stop-hook-nudge.sh`

`git status --porcelain` is how `stop-hook-nudge.sh`, the reference Stop hook for Claude Code self-hosted runners, finds staged, unstaged or untracked changes. With `d` set to `$CLAUDE_PROJECT_DIR`, the line is:

```sh
s=$(git -C "$d" status --porcelain --ignore-submodules=dirty -- . ':(exclude).claude/' 2>/dev/null)
```

Any output leads to a prompt to commit and push. The `':(exclude).claude/'` pathspec leaves out `.claude/` entirely, because operator-seeded settings and CLI-written runtime state (scheduler lock, worktrees, routine state) live there and aren't work to push. Self-hosted environments are in public beta on Team and Enterprise plans.